**Q: I keep hearing that letting each user approve MCP servers themselves is just bad design. Is that fair?**

Not as a blanket statement. In a standard Model Context Protocol (MCP) deployment, each user independently authorizes an MCP client to access each MCP server. For consumer applications this user-driven model is ideal, because individuals keep control over what can access their data.

The weakness shows up in enterprise environments, where the same arrangement creates friction and leaves security gaps. Security teams, for instance, can't enforce consistent access policies when each person authorizes on their own. For that setting, MCP offers the Enterprise-Managed Authorization extension, which moves the access decision to the organization's identity provider. Per-user authorization is a good match for consumers and a poor one for companies that need central control.